**Q: I opened a few Claude Code sessions, and now I spend all my time hopping between terminals clicking approve. Did I miss a setup step? Also, one of my projects isn't in Git. Does that matter?**

Both points are the infrastructure that parallel Claude Code sessions need. First, tune your permission settings so sessions are not waiting on approval prompts for commands your organization considers safe. That tuning covers the safe commands, not every command. Second, the project needs to be a Git repository, because isolation between sessions comes from worktrees. A worktree is a separate checkout on its own branch, and it stops sessions from colliding on files. Put the non-Git project into a repository before running parallel sessions on it.